**`BetaToolRunner` and top-level cache control**

`BetaToolRunner` is a client helper in the Anthropic Go SDK (`anthropic-sdk-go`) that handles automatic tool use loops. It arrived in version 1.26.0 on 2026-02-19. The same release also added top-level cache control to the API support, a feature also described as automatic caching. Both are therefore available to Go projects from 1.26.0 onward.